Viewing a usage report leaves an entry in the activity feed of the Compliance API, which `GET /v1/compliance/activities` lists for the authenticated tenant. The two reports have separate activity types, so they can be told apart. A look at the messages usage report is logged as `platform_usage_report_messages_viewed`, while a look at the Claude Code usage report is logged as `platform_usage_report_claude_code_viewed`.